# Vaults and their credentials in the Anthropic Python SDK

The beta namespace of the Anthropic Python SDK arranges credentials in two levels. A vault is the outer resource, reached through `client.beta.vaults`. A credential belongs to a vault and is reached through `client.beta.vaults.credentials`. The URL paths follow the same nesting, because every credential path begins with `/v1/vaults/{vault_id}`.

At the vault level, `create(**params)` posts to `/v1/vaults`. `retrieve(vault_id)` sends GET to `/v1/vaults/{vault_id}`, and `update(vault_id, **params)` sends POST to that same address. All three hand back a `BetaManagedAgentsVault`. A GET on `/v1/vaults` is `list(**params)`, whose result is a `SyncPageCursor[BetaManagedAgentsVault]`.

One level down, the collection path is `/v1/vaults/{vault_id}/credentials`. `credentials.create(vault_id, **params)` posts to it and returns a `BetaManagedAgentsCredential`. `credentials.list(vault_id, **params)` reads it with GET and returns `SyncPageCursor[BetaManagedAgentsCredential]`.

Methods that target one credential put `credential_id` first and take `vault_id` only as a keyword. Their base path is `/v1/vaults/{vault_id}/credentials/{credential_id}`:

| Method | Request | Returns |
|---|---|---|
| `retrieve(credential_id, *, vault_id)` | GET | `BetaManagedAgentsCredential` |
| `update(credential_id, *, vault_id, **params)` | POST | `BetaManagedAgentsCredential` |
| `delete(credential_id, *, vault_id)` | DELETE | `BetaManagedAgentsDeletedCredential` |
| `archive(credential_id, *, vault_id)` | POST to `/archive` | `BetaManagedAgentsCredential` |
| `mcp_oauth_validate(credential_id, *, vault_id)` | POST to `/mcp_oauth_validate` | `BetaManagedAgentsCredentialValidation` |

Two rows return something other than the credential itself: `delete` and `mcp_oauth_validate`. In the example below, `client` is the SDK client and the two IDs are already known:

```python
vault = client.beta.vaults.retrieve(vault_id)
credentials = client.beta.vaults.credentials.list(vault_id)
validation = client.beta.vaults.credentials.mcp_oauth_validate(
    credential_id, vault_id=vault_id
)
```